Submissions to a short-film festival arrive with director's statements, and the programming team wants a condensed version of each. One statement has been uploaded through the Claude Files API with `$client->files->upload()`, and the result is in `$file`. What remains is asking Claude about it.

In the Anthropic PHP SDK, the request is one user turn holding two content blocks: a `document` block that names the file by ID, and a `text` block carrying the instruction.

```php
$message = $client->messages->create(
    model: 'claude-opus-5-6',
    maxTokens: 1024,
    messages: [['role' => 'user', 'content' => [
        ['type' => 'document', 'source' => ['type' => 'file', 'fileID' => $file->id]],
        ['type' => 'text', 'text' => 'Summarize this document.'],
    ]]],
);
```

The Files API is out of beta, so no beta header is involved with SDK 0.43.0 or later. If the file was given an expiry that has passed, the message fails.